# Code review: resuming a deferred tool call with the Python Agent SDK

The app's `PreToolUse` hook is an Agent SDK callback hook. It returns `permissionDecision: "defer"` to pause a tool call until a person answers. This helper is meant to resume the session:

```python
async def no_prompt():
    return

async def resume_deferred_call(session_id):
    options = ClaudeAgentOptions(resume=session_id)
    async for message in query(prompt=no_prompt(), options=options):
        print(message)
```

**Comment 1: `no_prompt` needs a `yield`.** Placing `yield` after `return` makes the function an async generator that sends nothing.

**Comment 2: the callbacks are missing.** Resume with the same hooks and the same `canUseTool` callback (`can_use_tool` in Python) that the first run received.

**Comment 3: keep the prompt empty.** The pull request description suggests sending a short nudge on each retry. If the answer isn't ready, the hook may return `"defer"` again, and when that resume carried a prompt, Claude answers the prompt without the tool's result and never runs the call. Send no prompt until the hook returns `"allow"` or `"deny"`.

**Comment 4: inspect the result.** A deferral leaves the tool unexecuted and the call pending in the transcript. The turn's result has `stop_reason: "tool_deferred"`, the `session_id`, and `deferred_tool_use` with the tool's `id`, `name`, and `input`.

**Comment 5: pin the version.** This resume pattern requires Python SDK v0.2.191 or later (TypeScript SDK v0.3.339 or later).

Revised version:

```python
from claude_agent_sdk import ClaudeAgentOptions, query


async def no_prompt():
    return
    yield  # Makes this function an async generator


async def resume_deferred_call(session_id, hooks, can_use_tool):
    options = ClaudeAgentOptions(
        resume=session_id, hooks=hooks, can_use_tool=can_use_tool
    )
    async for message in query(prompt=no_prompt(), options=options):
        print(message)
```